Deletion by the developer is what ends the life of an agent transcript. Until that step is taken, the transcript is kept, which follows from how Claude Managed Agents models its work: each session is a stateful resource. Managed Agents is a beta on the Claude API and Claude Platform on AWS. Zero data retention (ZDR) does not cover it, apart from the case of self-hosted Managed Agents under Legacy ZDR.